**Q: New to this. Once my host knows about skills from MCP servers, what does the model actually get to see, and what do my users see?**

Under the illustrative host design in SEP-2640 (MCP Skills Extension, created 2026-04-23), the model's context holds one list of enabled skills, with filesystem skills and MCP-served skills mixed together. Each item shows the `name` and `description`, which tell the model what the skill is for, plus the skill's identity: your host's label for the originating server and the `SKILL.md` URI. The model passes that identity when it loads the skill.

Users see the same merged list in the host's UI, where they can inspect skills and enable or disable each one. The UI also shows provenance, so a user can tell which server supplied a skill. These are recommendations, not normative requirements.